**Q: Am I right that the Spinach AI plugin for Claude only hands over meeting summaries?**

No, the listing describes more than summaries. According to its page in the Claude marketplace, the Spinach AI plugin gives you access to three kinds of material from your team syncs: summaries, key decisions and action items, directly within your workflow. The listing also says you can ask Claude questions about recent discussions, track open tasks and recall specific project details. For example, you might ask what your team decided about a project in a recent sync, or which action items are still open. The plugin supports this by connecting Claude to your Spinach AI meeting history.